**Quick check before migration day: can our services keep the same Anthropic API key once we switch to Claude Platform on AWS?**

No. A Claude Platform on AWS organization is a new one, and three things from your first-party Anthropic organization stay behind: API keys, workspaces, and Claude Console settings. None of them carry over.

Put two tasks on the migration plan. First, create the workspaces you need inside the new Claude Platform on AWS organization and recreate your configuration there. Second, switch each application to Claude Platform on AWS authentication, which means AWS credentials or an API key generated in the AWS Console. Budget time to redo any Claude Console settings your team adjusted in the old organization.